Reusing old hours for a revised drawing is as wrong as pricing the job on a routing that has been superseded, according to Anthropic's Claude for Manufacturing plugin. Every operation's cut may differ under the new drawing. The job therefore returns to step 7 of `rfq-to-quote`, gets a fresh geometry estimate and another Gate 3, and has its hours re-derived. This is how the plugin's `quote-build` skill distinguishes a drawing revision from a customer counter.